Priya runs a small bakery and keeps her work in Claude split into separate projects: one for the launch of her new website and one for her monthly newsletter. While working on the website, she needs something the newsletter project would know, and she wonders whether one can simply ask the other.

Anthropic's Claude changelog answered this on December 22, 2026, with an entry titled "Projects can now message each other." The feature belongs to Projects in Claude and was announced as a beta. A user who runs more than one project can let one project message their other projects. The changelog's own illustration matches Priya's case closely: it shows a project chat where a project named Website launch asks a project named Newsletter a question and gets its answer back.